A site owner who asks for the surest way to keep something out of Claude's web search answers has a simple option available. Anthropic names one approach as the best among its blocking and removal methods, and it works regardless of what type of content is involved. That approach is deleting the content from the owner's own website, which keeps it from showing up in outputs where Claude has searched the web.